**Offering tools to the model in an MCP sampling request**

A Model Context Protocol (MCP) server that wants tool calling during sampling lists its tool definitions in the request and can say how tool use is chosen. SEP-1577 ("Sampling With Tools", created 2025-09-30, now a Final historical record and not the authoritative specification) introduced no new type for the definitions: they go in `tools?: Tool[]`, reusing `Tool`. The choice among `"auto"`, `"required"` and `"none"` goes in the `mode` field of `toolChoice`, typed as the new `ToolChoice`. Both params belong to the `sampling/createMessage` method, and both may be omitted.

```typescript
interface ToolChoice {
  mode?: "auto" | "required" | "none";
}
```